**Channel member edits in Claude Tag: Inherit, Allow, Block. What does each do, and what if everything is left on Inherit?**

The setting governs what members of a Slack channel can change for Claude in that channel. **Inherit** follows the parent scope's setting, where a channel's parent is its workspace and a workspace's parent is the **Slack** page. **Allow** lets members edit channel instructions from the **Configure** link in Claude's reply footer. **Block** covers more than instructions: members can't change channel instructions, the channel's default model, or its **How Claude participates** setting, although a channel manager still can in a channel assigned to them. When every scope in the chain is on **Inherit**, the result is **Allow**.